The `<swot>` tag in Anthropic's competitor template shows that an example format for Claude can nest XML elements and carry formatting hints. It contains four child tags, for strengths, weaknesses, opportunities and threats, and each holds the hint "- Bullet points".

```text
<swot>
  <strengths>- Bullet points</strengths>
  <weaknesses>- Bullet points</weaknesses>
  <opportunities>- Bullet points</opportunities>
  <threats>- Bullet points</threats>
</swot>
```

In that market-intelligence example, Claude filled all four child tags with bulleted lists for both AcmeGiant and AcmeDataCo.